Contract work from inside Claude is covered by the tools `create_contract`, `get_contract`, `get_contract_creation_schema` and `join_contract`, along with a pair for status messages, `add_contract_status_message` and `delete_contract_status_message`. All six appear in the tool list of the LawVu integration in the Claude marketplace, which connects Claude to the matters and contracts of an in-house legal team.